**Head versions are off limits to redact**

A head version is the latest version of a memory that still exists in a Claude Managed Agents memory store (beta). Such a version cannot be redacted. It becomes eligible once it stops being the live head, which happens in either of two ways: a newer version of the memory is written, or the memory is deleted. Redacting the old version is the second step. This Python example takes the delete route, with `version_id` identifying the former head:

```python
client.beta.memory_stores.memories.delete(
    mem.id,
    memory_store_id=store.id,
)
client.beta.memory_stores.memory_versions.redact(
    version_id,
    memory_store_id=store.id,
)
```